A journal has sent Dmitri's immunology paper back with notes on one plot: the legend hides data points and an axis label is wrong. His habit is to dig through the plotting script, guess which line controls the legend, and rerun everything.

With Claude Science, the beta set of scientific research tools in Claude, he works on the figure directly. He clicks the part of the figure he wants fixed, such as the legend, and tells Claude what to change. He repeats this for the axis label until the figure is ready to publish.

For looking at the biology itself, Claude Science offers interactive viewers, where Dmitri can explore cell types, gene expression and proteins. He needs a Pro, Max, Ultra, Team or Enterprise plan, and on Team or Enterprise an Owner sets up Claude Science first.